**Sketching the branches for a Purview label blocker on our Inference hooks server. How should they split?**

Give each answer its own branch. With file checks (beta, for Claude Enterprise organizations), every file frame sent to your AI security server reports a Microsoft Purview sensitivity label (MIP label) result in `file.sensitivity_labels.type`. For `found`, compare label GUIDs against your blocklist and deny on a match. For `not_applicable`, decide from the frame's other fields. For `unreadable` and `not_checked`, your rule must state a deliberate allow or deny. Send any value you don't recognize down the `not_checked` path, as this Python does:

```python
KNOWN = {"found", "unreadable", "not_applicable", "not_checked"}

def label_answer(frame):
    answer = frame["file"]["sensitivity_labels"]["type"]
    return answer if answer in KNOWN else "not_checked"
```